Custom role permissions and the user-level setting are the third and fourth levels of feature access in Claude Enterprise. Once a feature is enabled at the organization level, a member whose role is "Custom" has it if any of their custom roles grants it. The user-level setting comes next: the granted feature is available unless the member has disabled it in their own settings.